A day after a patent-search startup submitted a very large set of abstract summaries to Claude, a few hundred entries hold neither a summary nor an error message. Nobody on the team stopped the job.

Those entries carry the Message Batches API result type `expired`. A request receives it when the batch reaches its 24-hour expiration before that request could be sent to the model. Since Claude never received these requests, they have no message, and they are not billed. The developer can collect their identifiers with the Python SDK and place them in a new batch:

```python
import anthropic

client = anthropic.Anthropic()
missed = [
    result.custom_id
    for result in client.messages.batches.results("msgbatch_01HkcTjaV5uDC8jWR4ZsDV8d")
    if result.result.type == "expired"
]
```

`custom_id` is the unique label the developer gave each request at creation, so `missed` maps straight back to the abstracts.